**Posting a summary to Slack with Claude in Chrome**

Claude in Chrome can reformat a finished metrics summary and post it directly to a team channel in Slack. The user asks in a follow-up prompt once the summary is ready, for example: "Can you turn it into a few bullet points and post it to #product-weekly in Slack? Just the highlights and anything that changed significantly." This browser extension is available to all paid plan users.